**A denial that choosing differently can fix**

Some denied links trace back to the organization picked during approval: that Claude organization is unable to approve the app. Having the person select a different one is the fix. An app using the linked billing beta of Claude Platform OAuth recognizes this case by reading `error_description` on the `access_denied` redirect, where it says `the request cannot be approved for this organization`.